**Declaring a function as a prompt in a Python MCP server**

To offer a reusable instruction template from a Model Context Protocol (MCP) server written in Python, a developer decorates a function and gives the template a name and a short description of what it does. Anyone who has defined MCP tools or resources will recognize the approach, since prompts use a similar decorator style. The decorator for this job is `@mcp.prompt`.

```python
@mcp.prompt(name="format", description="Rewrites the contents of the document in Markdown format.")
```